**Updating Go code that sets beta system message options (Claude API, v2)**

After an upgrade to v2 of Anthropic's Go SDK (API version `2026-10-21`), `BetaMessageParam` is a union by role and no longer carries `ClearAt` or `OutputConfig`. Set both on the beta system role's own type, `BetaSystemMessageParam`. Then look for identifiers beginning with `BetaMessageParamClearAt`, which covers the type and each of its constants, and change that prefix to `BetaSystemMessageParamClearAt`.